A file named like `password.txt` inside an unpushed commit is one reason that Claude Code, in a terminal, holds commits back from an open pull request. Claude's follow-up work, called a watch, is affected too: none begins, and one already running on that pull request in the session ends. To send the commits anyway, use the `git push` line that you're given. To keep the file back, remove it from each unpushed commit. Repeat `/ship` after either choice. The `/ship` message starts `Nothing pushed` or `Nothing committed or pushed` and mentions your unpushed commits.